**What `content` omits when a resumable turn ends inside a block**

`content` lists only complete blocks in Resumable Messages, the Claude API beta behind the `resumption-2026-10-08` header. When the last response of a turn stops partway through a block, that block is missing from `content`, and the array may hold nothing at all. The unfinished output can still be read, either from `incomplete_content` or from the stream events that belong to the block:

```json
"incomplete_content": [{ "type": "incomplete_text", "text": "An ind", "citations": null }]
```

An application may display this partial output to its user, except when the response stopped with `refusal`.